**Could Keycloak still honor a key that was dropped from our self-hosted Claude Managed Agents deployment's key set?**

Yes, a removed key can keep working if you miss the last step. When the deployment has a new key set, act at once:

1. Replace the set in the identity provider, in **Validating public key**.
2. Replace it in the deployment's client, where the **Keys** tab imports it as a **JSON Web Key Set**.
3. Open that client's **Settings** tab and click **Save**.

The **Save** click comes after both replacements, and it's on the deployment's client rather than on the provider.